Four pieces of information are the minimum an MCP (Model Context Protocol) client publishes when it identifies itself by URL. Its identifier, which must equal the document's own URL exactly, goes in `client_id`. The name people read in authorization prompts goes in `client_name`. The allowed redirect destinations form an array in `redirect_uris`. The token endpoint authentication choice goes in `token_endpoint_auth_method`, where public clients put "none". The file holding these fields has to be valid JSON and is called a Client ID Metadata Document. SEP-991, created 2025-07-07 and now a Final historical record, set these requirements.